**I assumed the Verification Portal link is made the same way everywhere. We have one deployment on the Claude API and one on AWS. Can I share the code path?**

Not for this step, because the link you create depends on the platform. Both cases aim at the same result, sending a user profile's end customer to the Verification Portal, but they use different kinds of link:

- **Claude Platform on AWS:** create an enrollment URL with `POST /v1/user_profiles/{user_profile_id}/enrollment_url`, an endpoint of the beta User Profiles API.
- **Claude API:** create an action URL instead.

Branch on the platform in your code. The AWS deployment calls the enrollment URL endpoint with the profile's `uprof_...` ID and forwards the returned `url`, while the Claude API deployment creates an action URL for its customer.